**Will Claude overwrite my contract if I upload it for redlines?**

*I want suggested edits on a .docx, but I'm nervous about the original changing.*

Your original stays as it is. When you upload a file in Chat, Claude creates a new version and does not edit the uploaded file in place. Working in a contained environment, Claude can take .xlsx, .pptx, .docx, or .pdf files and create slides, perform analyses, or add suggested edits such as contract redlines. To use these capabilities you need to give Claude access to external data sources, so toggle "Allow limited network access" on when you're prompted. When Claude finishes, download the result or open it in Drive.